Not one word of the prompt changed, yet a homebrewing assistant stopped reusing its cached library of recipes for one request. The developer's only edit had been to hand Claude Sonnet 4.6 its old fixed reasoning allowance again after a trial without it.

This is expected behavior of the prompt cache on the Claude API. The thinking settings count as part of the cached prompt, so a request with different settings does not match what was cached. Rolling Claude Sonnet 4.6 or Claude Opus 4.6 back from adaptive thinking (`thinking.type` `"adaptive"`) to extended thinking (`"enabled"` with `budget_tokens`, deprecated on both models) therefore makes the following request a cache miss. The first request after the original migration to adaptive thinking missed for the same reason.

The developer should restore the budget between turns and plan for that miss. Claude 4.7 and later models reject `"enabled"`, so this rollback isn't available on them.